**Archiving a session with a run still open**

If a Claude Managed Agents (beta) session is archived or terminated while a dynamic workflow run is open, a client should expect no closing turn from the agent; `session.status_terminated` follows instead. Every other run ending works differently. After the run's `workflow_run.status_ended`, the agent responds in a turn whose events are visible to the client, even though the thing that prompted the turn is absent from the event history. That unseen prompt from the server to the agent is called the run's ending notice.